# Timeline: one participant's share, from start to end

This sequence follows the Windows screen share capture example for the Zoom Meeting SDK, from the partner-built Zoom plugin in Anthropic's knowledge-work-plugins repository.

**Before the share.** The app builds a `MeetingShareCtrlEventListener`, the example's share event listener. Its constructor accepts a `ShareStartedCallback` (`std::function<void(unsigned int)>`, given the user ID) and a `ShareStoppedCallback` (`std::function<void()>`). Either may be left at its `nullptr` default. Here both are supplied:

```cpp
g_shareEventListener = new MeetingShareCtrlEventListener(
    [](unsigned int userId) { startShareCapture(); },
    []() { stopShareCapture(); }
);
g_shareController->SetEvent(g_shareEventListener);
```

**Another participant starts sharing.** `onSharingStatus` receives `Sharing_Other_Share_Begin` and fires the started callback with that participant's ID.

**The sharer is located.** After raw recording has started and the renderer exists, `getSharingUserId()` asks the share controller for `GetViewableSharingUserList()`, an `IList<unsigned int>*` of the IDs of people sharing right now. The helper reads `GetCount()` and returns `GetItem(0)`, the first sharer. With no controller, a null list or an empty list, its answer would be 0.

**Frames begin.** The `IZoomSDKRenderer` calls `subscribe(userId, RAW_DATA_TYPE_SHARE)`. If that succeeds, the example takes the optional step of saving frames through the renderer delegate's `enableFileOutput("share_capture.yuv")`.

**The share pauses and resumes.** `Sharing_Pause` and `Sharing_Resume` are written to the log, and no callback runs. The same holds for `Sharing_View_Other_Sharing`, `Sharing_Self_Send_Begin` and `Sharing_Self_Send_End`.

**The participant stops.** `Sharing_Other_Share_End` fires the stopped callback. `stopShareCapture()` then calls the renderer's `unSubscribe()`, followed by the delegate's `disableFileOutput()`, which closes the output file.